**MeisterTask MCP server: comment and discussion tools**

The MeisterTask MCP server, the connection between a MeisterTask workspace and an AI assistant, includes six tools for comments and discussions on notes. The Claude marketplace listing for MeisterTask shows three comment tools (create, update, delete) and three discussion tools (create, list, resolve):

```
mt_notes_comments_create
mt_notes_comments_update
mt_notes_comments_delete
mt_notes_discussions_create
mt_notes_discussions_list
mt_notes_discussions_resolve
```